**Why the Burkina Faso teams wanted to keep their dashboards**

The reason given for continuing with the dashboards after the pilot's end was that the teams "can no longer do without the insights these analyses provide." Those teams work for the International Rescue Committee (IRC) in Burkina Faso, where a pilot of offline health dashboards built with Claude ran about six months from onboarding to active use. Anthropic's customer story says they have no intention of stopping, and it attributes the quotation to Kristy Crabtree, the IRC's global lead of technology for programs.